**I've connected the Circleback plugin in Claude Code. Do I need to learn a query syntax to get at my meeting data?**

You don't. After the Circleback plugin is connected, you ask Claude natural questions about your meeting data in ordinary language. The plugin's listing in the Claude plugin marketplace suggests these prompts:

- "What did we discuss in last week's product meeting?"
- "Find all meetings with the engineering team this month"
- "What action items came out of my call with [client name]?"
- "Search my emails for discussions about the API integration project"

In the third prompt, replace the bracketed placeholder with your client's name. The examples narrow a request by time period, team, client or project, and the last one searches email.